A bash handler that reads `command` straight away misses one of the two inputs that Claude can send. With the Claude API's bash tool (`bash_20250124`), `tool_use.input` either carries a command string or asks for the shell session to be reset. The application tests for the reset request first. When it is present, the application resets its session and replies with a confirmation string. Only otherwise does it run the command. The reset request looks like this:

```json
{"restart": true}
```